**A size check that looks only at width and height misses resizes**

Suppose an upload step lets any image through when both sides are below 1568 px, assuming a standard-tier Claude model (one that isn't Claude 4.7 or later) will see it unchanged. A scanned page of 1075x1520 passes that check, yet the Claude API processes it at 924x1307, and returned coordinates refer to the smaller version. The check overlooked the second constraint, the limit of 1568 visual tokens, where the count is `ceil(width / 28) * ceil(height / 28)`.